Claude in Chrome is available to all paid plan users, and a person starts using it by installing the Chrome extension. After installation, Claude works with the browser sessions that the user already has. For example, a salesperson can install the extension, log into Google Calendar and Salesforce, and ask Claude to log today's calls, with no integrations to configure.